**`SELF_HOSTED_RUNNER_POST_TURN_SETTLE_MS`**

`SELF_HOSTED_RUNNER_POST_TURN_SETTLE_MS` caps how long the Claude Code self-hosted runner counts a session as busy for the `--drain-wait-sec` drain after a turn finishes, while the session's process reports the turn's end to Anthropic. It defaults to `7000` milliseconds and is read from the environment only. A value of `0` or an unusable value falls back to the default, so the hold can't be turned off. The setting requires Claude Code v2.1.275 or later, and self-hosted environments are in public beta on Team and Enterprise plans.